**Incoming requests from 160.79.104.0/21 and 153.61.208.0/20**

An MCP server that receives tool calls from Anthropic can see them arrive from `160.79.104.0/21` or `153.61.208.0/20`. To the firewall in front of that server, the calls count as incoming connections. Anthropic names addresses by its own direction of traffic, so it lists these two fixed IPv4 ranges as its outbound IP addresses, the ones it uses to send requests to customer systems.